Your Modal account, images, and data all remain yours after Claude Science's move from its desktop app into Claude. What does not transfer from the old Claude Science desktop app is the connection to Modal. For working with Modal in Claude, the Claude Directory offers a new Modal plugin at claude.ai/directory/modal.